**Has anybody measured what happens to billing when top-level effort changes partway through a Claude conversation?**

A raw-API probe on a current top-tier Claude model tested this. It re-billed the full prefix, the leading part of the prompt that the cache would otherwise cover, on 3 of 3 mid-conversation switches of the top-level effort. Across 9 continuations at the same effort, none re-billed it.

The cause is that on the Messages API the top-level effort shapes the rendered prompt. Keep the scope in mind: this was a small probe on one model, and the general rule is that such a switch can invalidate all or part of the cache. To see how your own app behaves, switch effort mid-conversation and watch `cache_read_input_tokens`.